Before trying to reproduce an impressive example she found, a product designer has three questions. Which model made it, and is it one the public can use? What exactly was it asked? And what failed along the way?

For examples in the `demos` directory of Anthropic's repository anthropics/claude-code-playground, the layout answers all three. There is one folder per demo, and each follows a shared template, `_template/README.md`. A demo written to that template includes the model used, the prompts, and what did not work. The model is limited to publicly available models only.

So she opens the folder for the demo she likes and reads those three parts. She should still expect differences, since the Anthropic DevRel team, which maintains the repository, warns that examples may break as Claude Code, the Claude API and the models change.